`SYSTEM_PROMPT` in Anthropic's Python orchestration mode example for the Claude API is a generic top-level system prompt. It says nothing about the mode, which is the session switch for default fan-out to parallel subagents. Whether the mode is on or off reaches the model only through mid-conversation system messages, a feature limited to the models and platforms that support it.

```python
SYSTEM_PROMPT = (
    "You are a helpful general-purpose agent. Answer the user's request directly."
)
```